**Incident review: a support chatbot on Claude Sonnet 5.5 stopped mid-conversation**

**Symptom.** Long chats began returning a 400 `invalid_request_error` from the Claude API that started with `messages.5.content.0` and said "Invalid `signature` in `thinking` block. The block is bound to a different conversation."

**Diagnosis.** That message means a thinking block the app sent back failed the prefix check, and the leading path locates the first failing block. The team checked three things against the logged request that originally produced the block: `system`, `tools`, and the messages ahead of it. The first two matched. An earlier user message had been rewritten by a cleanup job.

**First mitigation, which failed.** An engineer added `thinking.block_binding` to the request body and nothing else. The API answered with another 400 `invalid_request_error`, ending in:

```text
block_binding: Extra inputs are not permitted
```

The field is a beta feature, and the request lacked the `thinking-binding-controls-2026-08-01` beta header. The available remedies for this message are to add the header, turn thinking on, or remove the field.

**Second mitigation, which worked.** The app sent the header along with this configuration:

```json
"thinking": {
  "type": "adaptive",
  "block_binding": {"prefix_mismatch_behavior": "drop_block"}
}
```

Adaptive thinking was required, because `block_binding` works with no other thinking type on Claude Sonnet 5.5 (the same holds for Claude Haiku 5.5). Affected conversations were flagged so that the header and `"drop_block"` went out on the retry and on each request afterward.

**Prevention.** The cleanup job was removed, and the conversation store now only appends, which keeps new conversations from hitting the error.